Relinking is how a Linked billing customer (Claude Platform OAuth, beta) gets billed through a different Claude organization of theirs: unlink them, then send them to approve again with the same user profile and scope. The unlink has to come first, because until then the approval page offers only the organization that's already linked. Requests that bill the customer are refused until you exchange the new approval's code. Begin once someone with the Admin or Billing role in the other organization is ready to approve.